Before a morning of small chores, Gabriel used to edit a settings file to change how his Claude Code background sessions start, then edit it back at lunch.

Agent view, the research-preview screen opened with `claude agents`, makes that unnecessary. In the dispatch input, the box where new tasks are typed, he can enter `/model`, `/effort`, or `/fast` and press `Enter`. Every session he dispatches after that begins with the model, effort level, or fast mode setting he chose.

The choice belongs to that one agent view window. Nothing is written to a settings file, so there is no file for him to restore.

Version matters here: `/effort` and `/fast` need Claude Code v2.1.299 or later, and so does a bare `/model` with no value following it.